A loss that happens during a policy lapse, meaning from the lapse date up to but not including the reinstatement date, is excluded under EXCL-07 in the desk_agent eval's made-up Acme Insurance manual. From the reinstatement date onward the loss is covered again. The date of loss also cannot precede policy inception, and an endorsement whose effective date comes after the loss does not count. When coverage turns out not to be in force, the verdict is DENY. These date checks form step 9.1 of the manual's Desk Settlement Procedure in Anthropic's claude-cookbooks repository.